**Pull request: split `pdf-processing` into a main file and bundled files**

*Summary.* This change reorganizes our custom Agent Skill for PDFs so that `SKILL.md` keeps the common path and specialized material moves to Level 3+, the tier of bundled files that Claude loads as needed.

*New layout.*

- `pdf-processing/SKILL.md`: main instructions
- `pdf-processing/FORMS.md`: form-filling guide
- `pdf-processing/REFERENCE.md`: detailed API reference
- `pdf-processing/scripts/fill_form.py`: utility script

*Opening of the new `SKILL.md` body.* It has a title, a quick start with a Python example, and a link that hands advanced form filling to another file:

````markdown
# PDF Processing

## Quick start

Use pdfplumber to extract text from PDFs:

```python
import pdfplumber

with pdfplumber.open("document.pdf") as pdf:
    text = pdf.pages[0].extract_text()
```

For advanced form filling, see [FORMS.md](FORMS.md).
````

*Notes for reviewers.*

**Is this a supported use of bundled files?** Yes. Level 3+ accepts additional Markdown instructions, executable scripts, and reference materials such as database schemas, API documentation, templates or examples.

**Can the link be dropped?** Please keep `[FORMS.md](FORMS.md)`. Claude accesses bundled files only when they are referenced, so `REFERENCE.md` and `fill_form.py` need mentions in the instructions as well.

**The script is long. Does that cost context?** No. The pdfplumber snippet above is part of the `SKILL.md` body and loads with it, but a bundled script behaves differently. Claude runs it through bash, and its source code stays out of the context window entirely. Claude sees only the output. If we later add `validate_form.py`, what reaches Claude is a line such as "Validation passed" or a specific error message.